**`status.healthy` lags behind a repair**

`status.healthy`, the Claude Admin API field showing whether a customer-owned storage bucket passed Anthropic's latest check with a result, usually remains `false` after a fix until the next check passes. Get the bucket again to confirm the repair. The `external_storage.recovered` event from Claude API organization webhooks (beta) might not arrive, so it isn't something to wait for. When the field reads `true`, tell your Anthropic account team that the bucket works again, which lets them confirm whether Anthropic needs to recover data from the time it failed.